**I added the code execution tool, asked Claude a quick unit conversion, and it just answered without running anything. I thought including the tool forced it to use code?**

Including the tool makes code available without requiring its use. With the Claude API code execution tool present, supported models such as Claude Opus 5.6 still reply directly to simple arithmetic, well-known math facts, simple unit conversions or translations, and requests that are factual, conversational, or creative. Your conversion falls in that group.

When a request is borderline and you want code to run, say so in the prompt. Adding a phrase such as "run code to verify this" is the recommended approach.